Logs from a secondhand-furniture listing helper show the cached chat history being lost at three moments: when a seller attaches the first photo, when the app makes Claude call a pricing tool, and when it restricts Claude to one tool call at a time.

Each event matches a known trigger in the Claude API's prompt caching. The cache follows the order `tools` → `system` → `messages`, and these request changes invalidate the messages cache, the last level:

- Images going from absent to present, or from present to absent
- A different `tool_choice`, the setting for how Claude picks tools
- A different `disable_parallel_tool_use` value

A change invalidates its own level and whatever follows, and nothing follows `messages`. Where the app can hold these three steady within a conversation, it avoids these misses on the history.